**Q: Mythos Preview on Google Cloud. Can it return a `compaction` block?**

Claude Mythos Preview isn't among the supported models for on-demand compaction there. That holds for Claude Models on Google Cloud, whether Anthropic managed or Google managed, and for Microsoft Foundry (hosted on Anthropic). On-demand compaction is the beta Messages API feature in which a request carrying the `compaction` parameter gets back a signed summary block rather than a reply.

From the Mythos and Fable families, those three platforms support Claude Mythos 5.2, Claude Mythos 5.1, Claude Mythos 5, Claude Fable 5.2, Claude Fable 5.1, and Claude Fable 5. If you saw Claude Mythos Preview working with the feature, note that the Claude API does list it as supported. Whichever of these six models you pick, send the `compact-2026-09-04` beta header.